"Also skip the archived folders," a photographer types while a photo-library agent is midway through scanning with its tools. The developer wants the remark absorbed into the scan, not taken as a new job.

With the Messages API, the app can relay the follow-up as a mid-conversation system message placed after the next tool result. On a model such as Claude Opus 5.6, this lets Claude work the input into what it is already doing instead of switching to it as a fresh request.

```json
{"role": "system", "content": "The user added: also skip the archived folders."}
```

Claude Sonnet 5.5 and Claude Haiku 5.5 are exceptions. For those two models, add the user's words as a `text` block following the last `tool_result` block, which returns a tool's output, inside the same `user` message.